Three questions show whether an organization can use supported Covered Models (the Claude models that require data retention) under Legacy zero data retention by way of the Enterprise Frontier Safeguards (beta) application. Does it already have Legacy ZDR? Is it for internal use? Is HIPAA readiness off? All three need a yes, since applying doesn't enable Legacy ZDR for an organization that lacks it. The arrangement is called the data retention exemption, and when this application is where it came from, it leaves out requests under the Cyber Verification Program.